Calling Claude through the SDK, a flight-delay assistant on `claude-mythos-5-1` uses several tools. One turn halts with tool calls hanging and nothing to resume from, so the developer plans to append "please go on."

Because the requests enable Resumable Messages (a Claude Platform beta, header `resumption-2026-10-08`), special rules for the SDK and for tools apply, and the feature's fixes replace other features' steps for the same stop. Without a usable token, the turn needs preparing first:

1. Start the `user` message with a `tool_result` for each `tool_use` block, apart from skipped calls. After a refusal, send error results without running the calls.
2. Remove each `server_tool_use` or `mcp_tool_use` block that has no result and isn't skipped.
3. Remove each `connector_text` block that no tool call or `fallback` block follows.
4. To show Claude the incomplete text, copy it into a `text` block at the end of the `assistant` message.